A platform administrator restarts the machines that host her company's Claude Code runner during maintenance. The shutdown sends SIGTERM, the termination signal, and she wants developers who are still attached to get some time before the process goes away.

Claude Code 2.1.238 (August 20, 2026) added an option to `claude self-hosted-runner` for this: `--defer-shutdown-max-min <minutes>`. When SIGTERM arrives, the runner keeps serving attached sessions. After the given number of minutes it parks whatever is left, and then it exits.

To allow fifteen minutes, she starts the runner like this:

```
claude self-hosted-runner --defer-shutdown-max-min 15
```

The value is in minutes. With 15, sessions that remain a quarter of an hour after the signal are parked before the runner exits.